# Questions and answers: reads succeed but changes return `403`

These answers cover the Claude Tag API, a beta available to Claude Enterprise organizations only. The codes below appear in `error.details.error_code`.

**Listing works, so why is my update refused?**
Reading and changing need separate scopes. A read requires `read:claude_tag` and a change requires `write:claude_tag`. A key without the scope that the endpoint needs gets `api_key_scope_missing`, and the remedy is a key that has the right Claude Tag scopes.

**What does `claude_tag_writes_not_enabled` tell me?**
The limit is on the organization. Its message reads "changes through the Claude Tag API are not enabled for this organization", meaning that the organization can only read through this API. Your Anthropic account team can say what it is able to change.

**I only tried to clear a value. Why did I get `compliance_configuration_restricted`?**
The message says that the organization's compliance configuration doesn't let Claude Tag store anything new, and there are two possible causes. With a restricted compliance configuration such as zero data retention, every `POST` is refused, and clearing a value is no exception. With a customer-managed encryption key, the API can refuse some requests. Ask the account team about permitted changes in both cases.

**Can an organization with a restricted compliance configuration still delete things?**
Yes. The API continues to accept its `DELETE` requests. It can also remove a channel while Claude is still on in that channel, something that other organizations can't do.

**How do I tell these cases apart quickly?**
`api_key_scope_missing` points to the key, which you replace. The other two codes point to the organization, so they go to the account team.